Priya volunteers a few evenings a week answering questions on a developer forum. One thread keeps coming back in different words: someone is building a Zoom integration and is tired of making call after call to gather what one screen needs. She wants to know which reference fits that kind of question.

The Zoom plugin for Claude, in the partner-built section of the anthropics/knowledge-work-plugins GitHub repository, has a file for this case. Its `rest-api` skill includes the example `graphql-queries.md`, which is meant for forum questions that are really about "how do I fetch X without calling 10 REST endpoints". Priya can find it at this path:

```
partner-built/zoom-plugin/skills/rest-api/examples/graphql-queries.md
```

The file gives short practical guidance on Zoom GraphQL, a query interface separate from the REST endpoints, and lists pitfalls seen in forum threads.